**Q: To get good frontend output from Claude I need to spell out exact hex codes and detailed technical specs, right?**

No. Anthropic's article "Improving frontend design through Skills" (November 12, 2025) says detailed technical instructions are not required. Targeted language that gets the model thinking critically about design axes such as typography, animations, backgrounds and themes is enough to draw out stronger output. Anthropic calls this prompting at the right altitude, echoing its earlier context engineering article. Two extremes are to be avoided. The low-altitude one is hardcoded logic, and specifying exact hex codes is Anthropic's own example of it. The high-altitude one is vague guidance that assumes the model already shares your context.